**Q: We start our Claude Code self-hosted runners with an orchestrator. If I want them registering directly with Anthropic, is putting the flag on the orchestrator enough?**

No, there are three steps. First, reopen the runners' direct access to the Anthropic API. Second, set the `--no-agent-proxy-session-tokens` flag on the orchestrator. Third, update your `spawn-runner` hook so that every runner it starts has this variable set:

```bash
SELF_HOSTED_RUNNER_NO_AGENT_PROXY_SESSION_TOKENS=1
```

The flag belongs on the orchestrator and the variable belongs on each runner. Remember the trade-off: while direct API access is open, sessions can reach the Anthropic API without the self-hosted Agent Proxy, and they hold tokens that also work without it. Use direct registration only when you need it.